# How Claude Code remembers fast mode

Fast mode in Claude Code trades money for speed: each token costs more, and in return the session moves faster. That trade suits interactive work, where a person is waiting on each reply, such as iterating rapidly on a change or debugging live.

Whether a session starts in fast mode is governed by `fastMode`, a Boolean key. It may appear in any of the four settings files: user (`~/.claude/settings.json`), project (`.claude/settings.json`), local (`.claude/settings.local.json`) or managed (the settings an organization deploys).

```json
{
  "fastMode": true
}
```

A value of `true` enables fast mode in sessions where it is available, and `false` keeps it off. The key is unset by default, which also means off.

The `/fast` command can write the key for you. Running `/fast` stores `fastMode: true` in `~/.claude/settings.json`. Running the command a second time to switch fast mode off deletes the key.

Three exceptions limit what a saved `true` does:

1. **Google Cloud.** On Google Cloud's Agent Platform and on Claude Models on Google Cloud (Anthropic managed), `/fast` leaves the key unwritten, and Claude Code disregards a `true` that is already saved.
2. **Fable 5.2.** The saved value alone is not enough for this model. The person must also have run `/fast` while using Fable 5.2.
3. **The environment variable.** `CLAUDE_CODE_DISABLE_FAST_MODE` switches fast mode off for a single session, and no value of `fastMode` brings it back in that session.